**Memo: moving the valuation prototype to production**

*To the platform team.* Our prototype builds DCF (discounted cash flow) valuations of SaaS companies on the Claude API with `claude-opus-5-6` and the Python SDK. It relies on two Agent Skills, meaning folders of instructions and scripts run through code execution. We uploaded a custom DCF analysis Skill first, and each `client.messages.create` call now sends:

```python
container = {
    "skills": [
        {"type": "anthropic", "skill_id": "xlsx", "version": "latest"},
        {"type": "custom", "skill_id": dcf_skill_id, "version": "latest"},
    ]
}
tools = [{"type": "code_execution_20250825", "name": "code_execution"}]
```

Both entries float. Before launch, each needs a fixed version, and the two use different formats.

**The Excel entry.** Anthropic ships new versions of its pre-built Skills as it updates them, so `"latest"` can change under us. These versions are dates, in the form `20251013`. We will choose an exact date version of `xlsx` and pass it as a quoted string.

**The DCF entry.** Custom Skill versions have generated IDs that look like `skver_01AbCdEfGhIjKlMnOpQrStUv`. With `"latest"`, a version uploaded by anyone in the workspace immediately alters what production runs. The release step will publish the full bundle and record the ID it gets back:

```python
from anthropic.lib import files_from_dir

new_version = client.skills.versions.create(
    skill_id=dcf_skill_id,
    files=files_from_dir("/path/to/dcf_skill"),
)

container["skills"][1]["version"] = new_version.id
```

Development environments can stay on `"latest"`, which always picks up the newest version while analysts iterate on the valuation logic.